**CMEK on Claude Platform on AWS**

Claude Platform on AWS sets up customer-managed encryption keys (CMEK) differently from the standard Claude Admin API flow in two ways: the client is a different one, and there is no validate step. The standard flow registers an external key, validates it and attaches it to a workspace. Its middle step, written below in the Anthropic Python SDK for a registered `key`, has no counterpart on Claude Platform on AWS:

```python
client.beta.organization.external_keys.validate(key.id)
```